Test bills for a legal-citation formatting agent jumped during a dry run on Claude Fable 5.2. The traces show the model handing small lookups to subagents, the helper agents that it starts through a tool. The developer searched the system prompt and found nothing about handing off work.

Standing instructions to delegate can sit in three places: system prompts, skills, and agent files. In this project, an old skill tells the model to split up research among helpers. Anthropic advises reading those files before migrating to Claude Fable 5.2 and, if the model delegates too much in testing, removing the lines that are no longer needed.

These lines come first in the review, ahead of any rewrite of the subagent tool's description. Subagents can account for a large part of what a session costs, so the developer should also check which model they use by default.